**A handful of images or a whole folder**

For a few uploaded images, a claude.ai chat is enough for a detailed check as long as Claude Opus 5.5 is selected, because the high-resolution reading comes from the model itself. Auditing around 200 files is different: the model needs the assets and reference documents together, working context to cover them all in one task, and possibly a schedule. Claude Cowork supplies those three things.